The `description` field sits in the YAML frontmatter of `SKILL.md`, the top-level file of a custom Agent Skill uploaded to Claude Platform. Three constraints apply to it: the value must be non-empty, it must be free of XML tags, and it may run to 1,024 characters at most. This example meets them:

```yaml
description: Builds monthly sales summaries from spreadsheet data.
```